To judge how risky a proposed AI agent is, a reviewer can examine four things: the untrusted content it ingests, the actions it can take and on whose behalf, its blast radius if it is misaligned, and the observability available to the reviewer. These are the four questions Anthropic asks when an agentic use case reaches its review process. Deputy CISO Jason Clinton lists them in "Zero risk isn't the job: a CISO's guide to agentic AI."